The Blender connector helps with understanding a Blender setup that someone else built. Claude can walk through the Geometry Nodes modifier on the active object and explain what each node group does, following the order in which data flows through them. It can write those notes as frame labels inside the node editor, so the explanation is saved in the file. The connector works from Claude Desktop with Blender on the same machine.